**I wrote my own loop that shuttles memory tool results back to Claude, and it's ugly. Can the Python SDK run it and just give me the last message?**

Yes, the tool runner in the Python SDK's beta namespace does that. Put the memory tool object itself in `tools`, then call `until_done()`:

```python
import anthropic
from anthropic.tools import BetaLocalFilesystemMemoryTool

client = anthropic.Anthropic()
memory = BetaLocalFilesystemMemoryTool(base_path="./memory")

runner = client.beta.messages.tool_runner(
    model="claude-opus-5-6",
    max_tokens=1024,
    messages=[{"role": "user", "content": "Remember that our standup moved to Tuesdays."}],
    tools=[memory],
)

final_message = runner.until_done()
print(final_message.content)
```

`runner.until_done()` hands back the final message, and you read Claude's answer from its `content`. The `memory` object here is the ready-made local-filesystem implementation, storing files under `./memory`.